`~~knowledge base` is one of the category placeholders in Anthropic's Operations plugin, part of the knowledge-work-plugins repository, and it stands for the knowledge base tool that the user connects. The included MCP servers for this category are Notion and Atlassian (Confluence). Guru and Coda are listed in the plugin's connector table as other options.